The `--config` path passed to `doctor`, the command that diagnoses a Claude Enterprise MCP tunnel client that never connects, differs by install. On Helm, run it against a pod that isn't Ready:

```bash
kubectl -n mcp-tunnel exec <pod> -c tunnel-client -- \
  /tunnel-client doctor --config /etc/tunnel-client/config/tunnel-client-config.yaml
```

On Docker Compose, run it in the deployment directory:

```bash
docker compose exec tunnel-client /tunnel-client doctor --config /etc/tunnel-client/config.yaml
```

Fix whichever check fails. Both commands need a running pod or container.